**Claude keeps answering price questions directly and ignores my lookup tool. Its description says "Searches product data." What should I change?**

Rewrite the description so it says when to use the tool. In the Claude API, Claude relies on a user-defined tool's `description` to decide whether to call it, and yours only states what the tool does. Make it detailed and prescriptive about the trigger, for example: "Call this when the user asks about current prices or recent events". Keep the explanation of what the tool does and put the trigger condition alongside it. This matters especially on recent Claude Opus models, which reach for tools more conservatively.